**Worked example: an API version move, from terminal to pull request**

Suppose a developer maintains a project that calls the Claude API and runs Claude Code 2.1.307, Anthropic's agentic coding tool. She wants the code on API version `2026-10-21`. That release added a command for the job, so she types it in her session:

```
/claude-api api-version
```

Partway through, one tool call comes out unparseable. Under the 2.1.307 recovery rule, Claude Code retries that call up to twice, and the turn ends with an error only if the retries do not rescue it. In this example the first retry works and the migration continues.

She opens a pull request that uses Code Review, the feature in which Claude reviews pull requests, and subscribes it with a comment:

```
@claude review always
```

The first review raises two blocking findings. She fixes one and leaves the other for later. The re-review does not begin with LGTM ("looks good to me"), because version 2.1.305 changed re-reviews so that they no longer open that way while earlier blocking findings are still open.

Later she decides that the pull request no longer needs the subscription, and she does not want another review to start. Version 2.1.307 added a comment for this:

```
@claude review stop
```

It ends the `@claude review always` subscription on that pull request without starting a new review. The words `off` and `pause` are also accepted in place of `stop`.